An agent that prepares grant applications does its drafting on Claude Opus 5.5, and the developer routes chores such as reformatting citations to Claude Haiku 5.5 by changing the model on the same long conversation. Those switches force a full cache rebuild, which eats into the savings.

Prompt caches on the Claude API are model-scoped. A model switch invalidates the tools, system and messages caches alike. Changes to tools, system prompt content or effort have cache-preserving forms on supporting models, but a model switch has none.

The design that keeps the cache is to hold the main loop on one model and spawn a subagent, a separate helper, for cheaper sub-tasks. Here the drafting conversation stays on Claude Opus 5.5 with its cached prefix, while a Claude Haiku 5.5 subagent handles the citation formatting.